A developer who wants help across the whole life of a software project, starting at initial setup and continuing through deployment and support, needs something closer to a teammate than a snippet generator. Anthropic designed Claude Code for that position. The useful mental model is an additional engineer on the team, one that collaborates at each phase of the work instead of only writing code when asked.